# Questions about EFS buckets that a workspace no longer uses

These answers cover customer-owned storage, an Amazon S3 or Google Cloud Storage bucket that you own and that a workspace uses with Enterprise Frontier Safeguards (EFS), which is in beta.

**Our workspace stopped using its bucket, and the Claude Console says Draining. What does that mean?**
No workspace uses the bucket at present, but one did. You need to keep the bucket, and you need to leave Anthropic's access to it in place.

**Does Anthropic keep checking it?**
Yes. The once-a-day check covers buckets that a workspace uses and buckets marked **Draining**. That is in addition to the check Anthropic makes before a workspace uses a bucket for the first time. A passing daily check doesn't prove that the IAM roles for Transcripts and Safety Cases work, since it can pass while they fail.

**Will the label change if the check fails?**
No. **Draining** stays **Draining** through a failed check. An inconclusive daily check also changes nothing: the status and last-checked time hold their values even when the bucket has stopped working.

**Who hears about a failure?**
Usually, Anthropic emails the members of your organization who can manage encryption keys, and this includes failures on draining buckets. Organizations on Claude Platform on AWS or Claude Models on Google Cloud (Anthropic managed) differ: there the email usually goes to whoever completed the organization's setup.

**How is Deleting different?**
**Deleting** appears while Anthropic finishes a delete of the storage destination, and the destination can't be used. For an Amazon S3 bucket, the Admin API expresses this as `status.type` of `draining` with the field `removal_started` set to `true`.